**What a `settings.read` hook can't set**

`settings.read` is the hook through which a Claude Code mod (a plugin that extends Claude Code through hooks) returns values when Claude Code reads settings. Two kinds of value have no effect when returned this way. Permission rules from the hook aren't checked on tool calls, and `env` entries from the hook don't become environment variables. A settings file works for both kinds. For `env` alone, `$.env.set` is an alternative.